**Q: I'm new to finance tech. What does Anthropic mean by a "new operating model" for investment firms?**

The phrase is the title of a chapter in Anthropic's guide "The AI investment firm". Anthropic's argument there is that the working day of any team in a financial firm contains both routine work and decisions that need human input. Before AI, people had to handle both kinds themselves. Now, the guide says, Claude can take on the routine work, and people can concentrate on decision-making and on work that requires judgment. The chapter presents this as the same working day seen before and after Claude picks up the routine tasks, and it sets out the split for each seat at the firm.